An organization that has disabled one of its Claude API keys and wants it working again can switch it back on with a single POST request. This works for disabled keys only, since archived and expired keys cannot be revived, and disabled Admin API keys have to be handled in the Console instead. The request goes to `POST /v1/organizations/api_keys/{api_key_id}/enable`, the Enable API Key endpoint of the beta organization API.